Each morning a news briefing app sends many requests with one unchanging tool list: web search, a custom tool for reader preferences, and the wait tool. The developer wants that repeated block cached but doubts that Anthropic's own tools can hold the marker.

They can. In the Claude API, `cache_control` on a tool definition sets a prompt-cache breakpoint at that definition:

```json
"cache_control": { "type": "ephemeral" }
```

All tool types accept it. That includes server tools such as `web_search_20260318`, user-defined tools like the preferences lookup, and the wait tool (`wait_20261101`), which takes no other optional tool definition property. On `computer_toolset_20260801` and `browser_toolset_20260801` it goes on the toolset entry, not inside member `configs`.

A tool that sets `defer_loading: true`, the on-demand loading option, can't carry `cache_control`. Choose a non-deferred tool for the breakpoint.